**What input schema and name do I give Claude's memory tool?**

You write no schema at all. The memory tool, which lets Claude keep files across conversations, is provided by Anthropic, so its whole configuration is a `type` of `memory_20250818` and a `name` that must be exactly `memory`. You can't pick a different name. With the Python SDK:

```python
import anthropic

client = anthropic.Anthropic()

message = client.messages.create(
    model="claude-opus-5-6",
    max_tokens=2048,
    messages=[{"role": "user", "content": "Help me answer this support ticket."}],
    tools=[{"type": "memory_20250818", "name": "memory"}],
)
print(message)
```

Those two fields finish the request side on the Claude API. Your application still needs a client-side handler to run the memory commands that Claude requests.